**Stopping a Home Screen tile from spending money**

Dev, a graduate student, had Claude build an iPhone tile that quizzes him on vocabulary. Exams are over, his plan's usage limit is used up, and he wants the extra charges to end.

His tile is one of the Home Screen widgets that Claude for iOS makes in a chat, in beta on the Pro, Max, and Ultra plans. Past a plan's limit, such widgets use usage credits if credits are on. Dev has two ways to stop that:

1. Delete the widget, then check Scheduled for a task that belonged to it, because each run of a scheduled task can also use credits past the limit.
2. Turn off usage credits in Settings > Usage.

With the second route he keeps the widget, but past the limit a widget that asks Claude says "Usage limit reached."